**A response ended on `max_tokens` and had a tool call block in it. My Go code ran the tool anyway. Was that safe?**

No. In the Claude API, any stop reason other than `tool_use` can leave a tool call cut off, so finding a tool call block in `resp.Content` doesn't show that the call is complete. A hand-written tool loop in the Claude Go SDK should gate execution on the stop reason. Handle `pause_turn` first (a server-side tool hit its iteration limit, so you re-send), then leave the loop unless the stop reason is `tool_use`:

```go
if resp.StopReason == anthropic.StopReasonPauseTurn {
    continue // cap consecutive resumes with a counter
}
if resp.StopReason != anthropic.StopReasonToolUse {
    break
}
// execute tools only below this line
```

The Go SDK's beta tool runner already declines to run a tool call that `max_tokens` cut off.